A consultancy's administrator wanted Claude Code to stop publishing artifacts from engineers' sessions. She left the relevant MCP server off the approved list, saw no change, and then planned to block it by name.

Neither step is reliable. On Claude Code v2.1.337 or later, the `claude-artifacts` server that Claude uses to publish artifacts can load without an entry in `allowedMcpServers`, so omitting it from the allowlist does not keep it out. Adding it to the denylist, `deniedMcpServers`, may not end publishing either, because Claude might still publish with the built-in `Artifact` tool. The control that fits her goal sits outside the MCP lists: to stop Claude from publishing artifacts, she turns artifacts off for her organization.